**Authenticated git access with no TLS interception**

Suppose an agent built on Claude Code or the Agent SDK must work with a remote git repository, must never see the credentials, and you don't want to intercept TLS traffic. The agent can send its commands to a git MCP server, which passes them to a git proxy running on the host. Authentication is added there, outside the agent's security boundary, and only then is the remote repository contacted. All that the agent can observe is the tool's interface. This design, in which an MCP server or custom tool hands requests to a credential-injecting proxy, is the custom tools approach.